**Claude can't see my browser directly, so how does it learn which tab is open and what's in it?**

Your application tells it through a `browser_state` content block placed inside a `tool_result`. With the browser use tool (`browser_toolset_20260801`), the result of a `navigate` call uses this block to report the tab it loaded:

```json
{
  "type": "browser_state",
  "tabs": [
    {
      "tab_id": "tab-1",
      "title": "Documentation",
      "url": "https://example.com/docs",
      "active": true
    }
  ]
}
```

The `tabs` field is an array, and each entry carries four fields: `tab_id`, `title`, `url`, and `active`. The block goes in the result's `content` array, where it can sit beside a text block such as "Navigated to https://example.com/docs".